**A checklist for validating system message position**

*I'm writing a pre-send validator for our Claude Messages API wrapper. When exactly is a `role: "system"` entry with content legal?*

Check three conditions. A mid-conversation system message (available on select models) that carries `text`, `tool_addition`, or `tool_removal` blocks returns a 400 error if any of them fails:

1. The entry directly before it is a `user` turn, including one with `tool_result` blocks, or an `assistant` turn that ends in a server tool result.
2. An `assistant` turn comes next, or the message ends the array.
3. It does not sit between a `tool_use` block and its `tool_result`.

Add two refinements. After an `assistant` turn ending in a server tool result, only `text` blocks are accepted. Consecutive system messages are evaluated as one group.